A localization service translates hundreds of game dialogue files with a dynamic workflow on Claude Managed Agents (beta), in which the main agent writes a workflow and that workflow writes prompts for its agents. One rule matters everywhere: character names stay untranslated. The developer put it in the main agent's system prompt, but some files come back with renamed heroes.

For a rule that must reach every agent, the system prompt should also demand that it be passed along verbatim:

```text
Never translate character names. State this to every agent word for word.
```

The developer then verifies delivery by searching the workflow for the rule's words, here "Never translate character names". The API returns the workflow on no stream or endpoint, so getting it means asking the agent to print it. That is a paid turn, and the result is the agent's copy, not a record.